**Q: I remember the data-visualization skill in Anthropic's Data Analyst plugin having separate color settings for categorical, sequential and diverging data. Am I remembering that properly?**

**A:** You are. The Python setup of this skill, in anthropics/knowledge-work-plugins, defines three palettes under a comment that labels them colorblind-friendly:

```python
# Colorblind-friendly palettes
PALETTE_CATEGORICAL = ['#4C72B0', '#DD8452', '#55A868', '#C44E52', '#8172B3', '#937860']
PALETTE_SEQUENTIAL = 'YlOrRd'
PALETTE_DIVERGING = 'RdBu_r'
```

The categorical palette is a list of six hex colors, while the sequential and diverging palettes are each given as a single name. The skill's bar chart and histogram patterns both draw with the first categorical color, `PALETTE_CATEGORICAL[0]`.